**What an async tool result may contain**

Content that is valid in an ordinary `tool_result` block on the Claude API is also valid in the results of an async tool call, with one exclusion. For that excluded content, the application can't answer early with a running result and deliver the output later as a late result. It waits until the tool completes and replies once, so the first result is the final one. The excluded content is the `tool_reference` block, which neither running results nor late results can hold.